**Teaching Claude how to call the PagerDuty API**

Giving Claude a PagerDuty API key covers access, but Claude also needs to know how the API is called. In Claude Tag these are two paired pieces. The PagerDuty connector holds the connection details for PagerDuty's HTTP API, and the knowledge of how to use that API comes from the PagerDuty plugin in Anthropic's plugin marketplace. Admins connecting PagerDuty should add both.